`allowed-tools` is a frontmatter field in a skill's `SKILL.md`. According to the skill authoring reference in Anthropic's Small Business plugin, it pre-approves tools and does not grant new ones. A skill should therefore declare only what its steps actually use. For a skill that reads files and fetches pages, this line is enough:

```yaml
allowed-tools: Read, WebFetch
```

The reference adds a firm rule about shell access: `Bash` is never added to a skill that does not run a shell command.